# Code review: keying skills in an MCP host

The Python below comes from a host that consumes Agent Skills through the MCP Skills Extension (SEP-2640, a Final-status proposal created 2026-04-23). Here `entry` is one item from a server's `skills/list` result, and `server_label` is the label that the host assigned to that server.

```python
registry[entry["frontmatter"]["name"]] = entry
approvals[entry["uri"]] = True
cache_dir = "cache/" + entry["frontmatter"]["name"]
```

**Line 1.** The `name` is a label and does not identify a skill. Inside one server the identifier is the `uri`, and across servers it is the server identity together with the `uri`. This line also lets a later server overwrite an earlier one. Same-named skills from different origins MUST be resolved in a per-origin namespace, and an MCP-served skill may not silently shadow or replace one from another server or from the host's filesystem.

**Line 2.** A `uri` has meaning only on the server that serves it. If two servers both publish `skill://refunds/SKILL.md`, this code extends one skill's approval to an unrelated skill. The registry, persisted approvals, the cache, and any tool or path that the model uses MUST all carry both halves of the identity.

**Line 3.** Any path where the host materializes skill content, whether a cache directory or a virtual mount, MUST encode the server identity as well as the `uri`. Skills with equal URIs from different servers then land in different places, and the originating server can be recovered from the path.

Suggested revision, with one possible path layout:

```python
from urllib.parse import quote

key = (server_label, entry["uri"])
registry[key] = entry
approvals[key] = True
cache_dir = "cache/" + quote(server_label, safe="") + "/" + quote(entry["uri"], safe="")
```

The revision fixes only the keys. What the user approved is still the entry's `resources` array of files.